**Including archived deployments in a Terraform listing**

Archived Claude Managed Agents deployments are excluded by default when the Anthropic Terraform provider lists deployments. To see them, set `include_archived` to true on the `anthropic_beta_deployments` data source; its default is false. That setting cannot be used together with the `status` filter, which selects `active` or `paused` deployments and returns both kinds when omitted. A block that requests archived deployments therefore leaves `status` unset.

```hcl
data "anthropic_beta_deployments" "with_archived" {
  include_archived = true
}
```